**Two chats share a timestamp. Is their order in the list predictable?**

*Also, which ID do I send to get the next page? Is it the last chat's `id`?*

The order is defined. The Compliance API chat list for Claude Enterprise sorts ascending, oldest first, by the `order_by` field, which defaults to `created_at`. Ties are broken by chat `id`.

For paging, use the cursor fields at the top level of the response: `first_id`, `last_id` and `has_more`. Take the response's `last_id` and pass it as `after_id` on the next request, which moves you toward newer chats. In an organization-wide query that cursor is an opaque string, so send it back exactly as received.